# Worked example: relaying a 429 to Claude Code

A developer signed in with claude.ai uses Claude Code through an LLM gateway. The upstream answers one request with status `429`, and the gateway returns these headers, along with the upstream's `anthropic-ratelimit-unified-*` headers:

```
retry-after: 20
x-should-retry: true
```

**Reading `x-should-retry`.** The gateway copied the upstream's value without changing it. Here `true` marks the response as retryable, and `false` would mark it as not retryable. Claude Code counts this header as one input to its decision about retrying a failed request, so it is not the only factor.

**Reading `retry-after`.** The value is an integer count of seconds, which is the form a gateway should return in place of an HTTP date. If Claude Code retries automatically, it waits at least 20 seconds first.

**Reading the rate limit headers.** On a `429`, Claude Code uses `anthropic-ratelimit-unified-*` to tell whether the developer hit a plan limit or spend cap, or only a temporary throttle.

**A variation.** Suppose the header had been:

```
retry-after: 90
```

Because 90 is above 60, Claude Code stops retrying and shows the error straight away. That cutoff applies outside `CLAUDE_CODE_RETRY_WATCHDOG` sessions.

**After a success.** When a later request succeeds, the gateway still forwards the upstream's `anthropic-ratelimit-unified-*` values unchanged, as it should on every response. Claude Code reads them on successful responses to show developers signed in with claude.ai their usage against plan limits.